# FAQ: when Claude asks and when it doesn't in Design and Slides

These answers cover designs and decks in Claude Desktop on third-party (3P). **Allow for this task**, offered in 20.3155.0 or later, tells Claude to stop asking in a task for the same kind of change.

**I chose Allow for this task. Why does Claude still ask about my logo file?**
The version may be the reason. Before 20.10192.0, Claude asks about every change that uses a file from outside the task's outputs folder. Before 20.12914.0, it asks before each upload of such a file.

**Which of my files does the choice cover on newer versions?**
Saves cover files in folders connected to the task from 20.10192.0, if Claude can read the file in that task without asking. Uploads cover those folders from 20.12914.0, which is also when both choices begin to cover attached files.

**Why do some files trigger a prompt even then?**
Claude keeps asking about a file in a connected folder whose name looks like a file of passwords or keys, and about attachments with some such names, `.env` for example. It also asks while a hook could run when it reads a file.

**How did Claude know about a comment that I never sent?**
From 19.56994.0, reading the comments on a design or deck shows Claude the unsent ones as well. Older releases show only the threads sent to Claude.

**Should Claude have asked before resolving that thread?**
No. Claude can mark any thread that it sees as resolved without asking. Replies need no approval in a chat, a task, or a scheduled run in the Claude tab, but Claude asks before replying in a Code session.